Tomás volunteers as the programmer for a sailing club and is writing a C# server that gives Claude for Desktop weather forecasts. When a lookup fails he wants a record of what happened, but after a print statement broke the server, he deleted all his diagnostics and now debugs blind.

He doesn't have to give up logging. For a Model Context Protocol (MCP) server in C#, the recommended practice is to use a logging library that writes to stderr (the standard error stream) or to files.

The destination matters because his server uses the STDIO transport. Writing to standard output (stdout), as `Console.WriteLine()` and `Console.Write()` do, corrupts the JSON-RPC messages and breaks a STDIO-based server. Tomás picks a logging library, confirms that its output goes to stderr or a log file, and restores his diagnostic messages through it.